An engineer on an event-ticketing help agent changed one instruction, ran his evaluation twice, saw a higher score both times and drafted the release note. Two good runs are weaker evidence than they appear.

Anthropic's tau2-bench retail searches with the Claude API skill's `hillclimb` command, an automated configuration search, produced two such false wins on Claude Sonnet 5. In the first search, a prompt edit scored 79.8% across two runs and then 74.3% across three fresh ones. In the second, an accuracy-focused edit also reached 79.8% on two runs, fell to 73.7% on three fresh runs, and was reverted. Even with nothing changed, identical runs of a starting configuration differed by as many as 5 tasks out of 57. `hillclimb` finishes by confirming its winner on fresh runs, and the engineer should do likewise before shipping, after measuring his baseline's run-to-run spread.